Users of a spreadsheet analysis tool stare at a spinner while Claude works on questions about their sales figures. As a stopgap, the developer rotates canned messages such as "Crunching numbers", which say nothing about the question asked.

On Claude Platform, the application can fill that wait with real content. It can stream a summary of Claude's thinking, the reasoning Claude does before replying, and display the summary as it comes in. The answer follows it. Anthropic's example "Streaming thinking summaries" demonstrates this sequence.

Two details shape the design. Setting `display` to `"omitted"` works against this goal, because the API then sends no thinking text ahead of a streamed answer. The full thinking is billed under any `display` value. Also, with adaptive thinking Claude determines per request whether to think, so the interface must handle turns with no summary to show.